A woman who runs a small landscaping company is about to send her quarterly numbers to the bank that holds her equipment loan. A spreadsheet that crashes doesn't worry her much, because she would notice. She worries about a tidy report with a wrong figure in it that nobody questions.

Anthropic's Small Business plugin, kept in the GitHub repository anthropics/knowledge-work-plugins, addresses that worry in its report-builder skill. The skill includes a reference file, `small-business/skills/report-builder/reference/gotchas.md`, that lists failure modes producing "a report that looks right and is quietly wrong." The file calls these the dangerous ones because owners forward these reports to banks, boards and accountants. Each entry explains why the mistake matters and then contrasts a bad version with a good one. The plugin's README adds that the owner, and where appropriate a qualified professional, should review all outputs before use.